Ten minutes after importing memories from his old AI assistant, Rashid, a civil engineer, opens Claude's memory and sees no change. He's about to run the import again.

The delay can be normal for his account. Rashid sees Memory in Settings > Capabilities, which means he's on Claude's legacy memory experience, and there the updated memory appears within 24 hours after the import is complete. Accounts on the new memory experience see it shortly after the import.

To look at the result later, he goes to Settings > Capabilities and clicks "View and manage memory," or, in the updated layout, goes to Settings > Your Claude and selects "Open" or "Manage" next to Claude's memory. Because imports are experimental, Claude may not always incorporate everything he imported.